No workspace may be using an external key if a platform plans to delete it and add the customer's key afresh. The other requirement is that the key's user profile field is wrong or missing; that field is `user_profile_id`, written `UserProfileID` in C# and Go, `userProfileID` in PHP and `userProfileId` in Java. In Enterprise Frontier Safeguards (EFS), this delete-and-add remedy addresses an error raised when attaching a customer's key, `key_profile_mismatch`.